**Does US-only inference carry a different surcharge on Claude Managed Agents than on the Messages API?**

The surcharge is identical: 1.1x the standard token rates. In Claude Managed Agents it is triggered by the agent's configuration. When `model.inference_geo` is pinned to `"us"`, this data residency multiplier applies to the tokens of every session that runs that agent.

Take Claude Sonnet 5.6, listed at $2 / MTok for input and $10 / MTok for output. Under a US-pinned agent, those work out to $2.20 and $11 per million tokens. Because the setting belongs to the agent rather than to one session, plan for the 1.1x factor across all sessions of that agent when you forecast token spend.